The Clinical Trial Initialization Skill in Anthropic's anthropics/healthcare repository uses "AI heart monitor" as its example of a vaguely described device and gives three clarifying questions for it. The first asks whether the device is intended for continuous monitoring in a hospital setting or for home/ambulatory use. The second asks which specific cardiac conditions it is designed to detect, such as arrhythmias, heart failure or ischemia. The third asks whether it is for initial diagnosis or for ongoing monitoring of known conditions.